**The `document` block of an initial user message**

A `document` block under `items.initial_events.user_message.content` has three read-only attributes in the Anthropic Terraform provider's `anthropic_beta_deployments` data source. `context` is a String with additional context about the document for the model. `source` is a nested object giving the source of the document data. `title` is a String with the title of the document.

```text
items.initial_events.user_message.content.document.context  (String)
items.initial_events.user_message.content.document.source   (Attributes)
items.initial_events.user_message.content.document.title    (String)
```